Chloe's integration test for a recipe-planning agent passes on some runs and fails on others. It reads the turn's final output as soon as the session says that it is waiting for input, and sometimes that output isn't there yet.

In the TypeScript Agent SDK, the waiting signal is a `session_state_changed` message (`SDKSessionStateChangedMessage`) with `state: "idle"`, delivered when `CLAUDE_CODE_EMIT_SESSION_STATE_EVENTS=1` is set. A turn's `idle` message and its `result` message can arrive in either order, so neither one proves that the other has come. Chloe should read the outcome when the `result` message itself arrives, or track both messages and continue once she has seen the two.

Her agent also launches background subagents, which raises a separate question about timing. Whether `idle` waits for background work, such as a background subagent or a workflow run, can be changed with `CLAUDE_CODE_BG_TASKS_REPORT_RUNNING`.